**Approving a Claude Code tool call from a phone**

A developer who steps away from the terminal can still approve or deny a waiting tool call if the session has a two-way channel, an MCP server bridging Claude Code to something like a chat app. The channel opts in to get a copy of the approval prompt and sends it to the phone. Answering in either place works, because whichever response reaches Claude Code first takes effect and the remaining prompt is closed. This capability is called permission relay. It belongs to channels, a research preview feature that Team and Enterprise organizations have to enable explicitly.